# Design note: moving the example bash handler toward production

**Context.** Anthropic's orchestration mode example is a Python agent on the Claude API that fans work out to parallel subagents. It uses the Anthropic-defined bash tool, declared as `{"type": "bash_20250124", "name": "bash"}`, and executes commands in local code. Each bash tool call passes through this dispatcher:

```python
def handle_bash_block(block) -> tuple[str, bool]:
    if block.input.get("restart") is True:
        return "Shell restarted.", False
    command = block.input.get("command")
    if not isinstance(command, str) or not command:
        return "bash error: no command was provided.", True
    return run_bash(command)
```

**Current behavior.** The order of checks is restart, validation, execution. A true `restart` returns a confirmation with no error. An absent, empty or non-string `command` returns an error. Anything else goes to `run_bash`, the helper that runs the command.

**The gap.** According to the `bash_20250124` contract, the session persists between calls. The example trades that away for clarity and opens a new subshell each time. Its restart branch only returns a message, since no lasting shell exists to restart.

**The change.** A production agent should back the tool with a long-lived shell. That makes the working directory, the environment and the `restart` action behave as documented.

**What to carry over.** The limits around execution are worth keeping with either kind of shell:

```python
BASH_TIMEOUT_SECONDS = 60
TOOL_RESULT_MAX_CHARS = 8000
```

The first constant bounds how long a command may run. The second caps the merged stdout and stderr, and longer output is cut and followed by a truncation note. The cap keeps a runaway command from filling the model's context window.